**No sandbox message in an SSH session doesn't always mean a confirmed sandbox**

A Claude Desktop SSH remote session stays silent when Claude Desktop (2.26454.0 or later) asked about the sandbox and couldn't read Claude Code's answer. The user sees no warning, so the sandbox has to be tested directly: open a session on that host and have Claude run the two commands listed under "Check that sandboxing works". The organization's OpenTelemetry collector receives this outcome with the `reason` `unknown`.